A hosted identity platform can act as the authorization server for Enterprise Managed Auth, the Claude Team and Enterprise feature that connects users to an MCP connector without OAuth consent, but confirm three capabilities first. It has to support the JWT bearer grant defined in RFC 7523. It has to run every validation check on the identity assertion, the signed JWT that Claude presents. It also has to be able to trust an issuer URL that doesn't belong to the customer's identity provider.